**Q: Contract's coming up for renewal and I'm not sure how healthy the account is. What does Common Room's call-prep skill have me check?**

For a Renewal/Retention call, the call-types guide in the Common Room plugin's call-prep skill names three checks: the engagement trend, open support tickets and champion status. The goal of the call, according to the guide, is to secure the renewal and address any risk. To justify renewing, it advises quantifying the value delivered, using usage stats and outcomes. Where risk signals appear, the guide says to address them directly and proactively, and to have a retention offer ready in case one is needed.